# Decision Guide: Matching a Need to a Setting or Feature in the Claude Apps

**You want a different model to answer.** Use the model selector, which opens when you click the name of the model you are using. That name sits at the top of the screen on mobile and below the text input on web and desktop. From the selector you can switch to another available model.

**You want to adjust how Claude works on its responses.** The Claude apps let you choose how much effort Claude puts into each response. You can also choose whether Claude uses extended thinking.

**You prefer a language other than English.** Select your language in Claude's settings. Set expectations by how widely used the language is: Claude has extensive training in English, does well in many other common languages, and has some ability in less common ones. For code, it has extensive knowledge of programming languages.

**You need more usage than the free plan gives.** Upgrade to one of the paid Claude subscriptions, which bring more usage and additional features. Compare them on the Plans & Pricing page at claude.com/pricing.

**You are moving over from another AI provider.** Use the memory import feature, which transfers memory from other AI providers into Claude and is open to Free, Pro, Max, and Ultra users. It covers memory only. Importing conversation history from another provider into Claude is not possible at this time.